Missed runs of a scheduled deployment (an agent run at set times) are not all replayed when self-hosted Claude Managed Agents recovers from an outage in which every server was down. Only the latest missed run starts, and it starts only if it is less than an hour late. To find out which runs were dropped, search the server's log for this text:

```
skipped a deployment's scheduled runs
```